**Worked example: a `.env` file for a Server-to-Server Zoom integration**

Suppose a developer is building a Zoom integration in which user consent is not required. The developer consults the OAuth environment variables reference in the Zoom plugin, a Claude plugin kept in the partner-built directory of Anthropic's knowledge-work-plugins repository.

The first step is choosing a flow. The reference advises Server-to-Server (S2S) OAuth where user consent is not required, and it recommends the Authorization Code flow when an app acts on behalf of a Zoom user. This integration fits the first description, so the developer picks S2S OAuth.

Next come the two keys that the reference marks as required without a condition. `ZOOM_CLIENT_ID` is the OAuth client identity and `ZOOM_CLIENT_SECRET` is the OAuth client secret. The reference gives one path for both: Zoom Marketplace -> OAuth app -> App Credentials.

The choice of S2S OAuth adds a third key. `ZOOM_ACCOUNT_ID` is required for S2S OAuth, where it is used for the account-level token grant. The developer takes it from the Server-to-Server OAuth app credentials in Zoom Marketplace.

With placeholder values, the file looks like this:

```bash
ZOOM_CLIENT_ID="your_client_id"
ZOOM_CLIENT_SECRET="your_client_secret"
ZOOM_ACCOUNT_ID="your_account_id"
```

Each line traces back to a stated requirement. The client ID and client secret appear because the reference answers "Yes" for them under Required, and the account ID appears because the reference ties it to S2S OAuth, the flow selected in the first step.